**Dividing the work between two teams**

An airline's crew scheduling agent runs on a self-hosted Claude Managed Agents server, and its model gateway takes only expiring tokens. The application team and the identity team want to know who supplies which address.

The `oauth_exchange` credential supplier gets each token in two steps, and each step has its own sub-block:

```yaml
inference:
  credentials:
    supplier: oauth_exchange
    assertion:
      url: "https://app.example.com/assertion"
      auth: { type: mtls, cert_file: /etc/callback/client.pem, key_file: /etc/callback/client.key }
    exchange:
      token_url: "https://login.example.com/oauth2/token"
      grant_type: "urn:ietf:params:oauth:grant-type:jwt-bearer"
```

`assertion` describes an HTTP callback that the application team builds. Its `url` is the address, and `auth` is how the server authenticates to it. The callback returns an assertion, a signed statement that is usually a JSON Web Token.

`exchange` describes the identity team's OAuth token endpoint through `token_url` and `grant_type`. The server trades the assertion there for the access token that it sends to the gateway.